**`inferenceCredentialHelperSilentRefreshEnabled` in Claude Desktop on 3P**

`inferenceCredentialHelperSilentRefreshEnabled`, when set to `false`, stops Claude Desktop on 3P from re-running the credential helper mid-session. The helper is the executable that prints the inference token. With this setting the app keeps the cached credential until the next session start and shows an expiry prompt in place of the re-run. Use it when the helper can't run safely outside the `interactive` context, the `CLAUDE_HELPER_CONTEXT` value meaning that the user started a session and is present.

```json
{
  "inferenceCredentialHelper": "/opt/corp/bin/corp-cred-helper",
  "inferenceCredentialHelperSilentRefreshEnabled": false
}
```